Planning hardware for a car-wash chain's booking app, an engineer hears "we'll host the agent ourselves" in a meeting and cannot tell how much software that puts on the company's servers.

Claude Managed Agents (beta) has two offerings with similar names. With self-hosted sandboxes, only the sandbox, the place where tool calls execute, sits on the company's infrastructure, and Anthropic keeps running the agent. With self-hosted Claude Managed Agents, the whole Managed Agents service runs on the company's infrastructure. If the goal is just running the agent's scripts locally, self-hosted sandboxes are the fit.

The distinction also affects data retention. Managed Agents is not eligible for zero data retention (ZDR), with one exception: self-hosted Managed Agents under Legacy ZDR. Sessions are stateful resources, and their transcripts persist until you delete them.